**Installing a private plugin from an unattended script**

Ravi builds developer container images overnight. One step installs a Claude Code plugin from a private registry, and nobody is at a keyboard to approve the credential script that the plugin wants to run.

That script is the plugin entry's `headersHelper` command, which prints the HTTP headers for the archive download and normally needs the user's acceptance. In a non-interactive shell, `claude plugin install` and `claude plugin update` take `--yes` to accept it:

```
claude plugin install my-plugin@your-marketplace --yes
```

For tighter control, Ravi can approve one specific command. He first does a run with `--json`, reviews the command it displays, and notes the `sha256` it reports. He then passes `--accept-command` with that `sha256`, which accepts only the command the earlier run displayed. With `--accept-command`, a changed command or archive URL makes Claude Code refuse, even when only the URL's query string changed.